A senior associate juggles fourteen open disputes. One needs a notice telling employees to preserve documents, another needs a timeline of events, and a witness will be questioned under oath on Friday. Anthropic's Litigation Legal plugin for Claude, one of 12 practice-area plugins built around specific legal roles, is the one designed for this seat. It manages matter intake and portfolio tracking, which covers the overview of her caseload. It also manages legal holds, demand letters, subpoena triage, chronologies, deposition preparation, privilege logs, and brief drafting. She can install it in Claude Cowork or Claude Code with a click, and its short setup interview learns her team's playbook, escalation chain, risk calibration, and house style.